**Claude stopped with `pause_turn` right after my one-turn reminder. Do I have to add the reminder again before continuing?**

No, the original still renders. A turn-scoped system message in the Claude Messages API (`clear_at: "next_user_message"`, beta header `mid-conversation-system-clear-at-2026-08-21`) is cleared by a later `role: "user"` message and never by an assistant turn. Continuing an assistant turn paused with `pause_turn` adds no user message, so the model keeps receiving the reminder's text on that continuation. The same holds while a server-side tool loop runs.

Client-side tools differ: a user message that carries only `tool_result` blocks counts as a user message, so there you append the reminder again after each one.